`"thinking.type.between_tools" is not supported for this model.` is a 400 `invalid_request_error` from the Claude API. It means that the request paired the `"between_tools"` thinking type with a model other than Claude Sonnet 5.5, the only one that accepts it. Change `thinking.type` to a value that the target model takes. Claude Opus 5 and Claude Haiku 5.5, for instance, take `"disabled"` at `high` effort or lower.